**Code review: handlers for web fetch and tool search results in the Claude Messages API**

The pull request adds Python helpers that read content blocks from the parsed JSON of a `POST /v1/messages` response.

```python
def fetched_text(block):          # type == "web_fetch_tool_result"
    return block["content"]["content"]["source"]["data"]

def found_tools(block):           # type == "tool_search_tool_result"
    return [r["tool_name"] for r in block["content"]["tool_references"]]
```

**Comment 1.** `fetched_text` assumes that the fetch succeeded. A `web_fetch_tool_result` block has a `tool_use_id` and a `content` with two possible types. Only `web_fetch_result` holds `url`, `retrieved_at` and a nested `document` block. The other type, `web_fetch_tool_result_error`, has an `error_code` and no document.

**Comment 2.** The name promises text, but a document's `source` can be a PDF. Plain text has `type: "text"` and `media_type: "text/plain"`, while a PDF has `type: "base64"` and `media_type: "application/pdf"`. Both use `data`, so check the type first. If you later store metadata, allow for null in `retrieved_at` (otherwise an ISO 8601 timestamp), in the document's `title` and in its `citations` configuration, whose `enabled` flag defaults to false.

**Comment 3.** `found_tools` makes the same assumption as the first helper. The `tool_references` array of `tool_reference` blocks, each with a `tool_name`, belongs to `tool_search_tool_search_result`. A `tool_search_tool_result` block can instead contain a `tool_search_tool_result_error`.

Suggested version:

```python
def fetched_text(block):
    result = block["content"]
    if result["type"] == "web_fetch_tool_result_error":
        raise RuntimeError(result["error_code"])
    source = result["content"]["source"]
    return source["data"] if source["type"] == "text" else None

def found_tools(block):
    result = block["content"]
    if result["type"] == "tool_search_tool_result_error":
        raise RuntimeError(result["error_code"])
    return [r["tool_name"] for r in result["tool_references"]]
```